Claude Managed Agents handles Model Context Protocol (MCP) servers in two places. The servers are declared on the agent, while the credentials come from each session, which references a vault. Because of this split, the agent definition holds no secrets. MCP connector support in Managed Agents is in beta for all models on the Claude API, Claude Platform on AWS and Claude Models on Google Cloud (Anthropic managed).